**The Twelve Steps of Claude for Manufacturing Onboarding, in Order**

A setup run of the `onboarding` skill in the Claude for Manufacturing plugin follows this sequence.

**Step 1.** The plant names its ERP, CAD, CMMS and documents systems, and the four supported connectors are tested.

**Step 2.** The plant drops its documents in bulk.

**Step 3.** The export folder and dropped files are reviewed, with each file confirmed one at a time.

**Step 4.** A time interview takes place, and a shared event is cross-checked for clock skew.

**Steps 5–9.** Vocabulary, sites, capability and machining data, standards and templates are captured.

**Step 10.** Commercial rates, which are for internal use only, are shown once for a yes.

**Step 11.** The profile is shown and written on approval, the config page is rendered, and the gaps list is produced.

**Step 12.** Connector options are reported for each named system outside the supported four. SAP, SolidWorks, Limble or a homegrown MES would all land here: any name is accepted, the system runs on exports, and the separate `custom-connector` skill does the connecting later, at a time the plant picks.

Two rules hold across the whole sequence. The first is "Hand-hold, don't interrogate." Claude is told to state the purpose of a step before asking anything in it and to read whatever the plant can hand over before asking for the rest. A question already answered by a document becomes *confirm or correct*, with the file named.

The second is "Setup never blocks." Each group of questions is deferrable. Deferred groups are listed as gaps alongside the skills they limit, and the run completes regardless.